**Q: I've led engineering teams for years, and legacy upgrades have always competed with the product roadmap. Am I right that Anthropic's Code Modernization Playbook claims a team can do both?**

Yes, that is the playbook's position. After describing the decisions that IT and engineering organizations face, such as maintaining legacy systems or upgrading them, and keeping a monolith or decomposing it into microservices, Anthropic's guide states: "You don't have to choose between code modernization and shipping your next great feature." This is Anthropic's argument, which it introduces as "the good news." The guide pairs that claim with a description of what it offers, namely actionable strategies for identifying modernization opportunities that have a high return on investment and that align with strategic business objectives.